**If we use Claude to analyze clinical trial protocols, that takes human reviewers out of the loop, doesn't it?**

It doesn't in the pilot that Anthropic's "Enterprise AI Transformation Guide for Life Sciences" describes. There, Claude ingests full protocols, cross-references them against guidance, flags inconsistencies, and produces structured summaries with cited protocol sections. Those summaries are produced for reviewer validation, so people remain part of the process. The guide calls clinical trial protocol analysis a low-risk way to move faster because a human validates every finding. That low-risk description depends on the human check staying in place.